**MCP `headersHelper` and the Claude Code trust dialog**

MCP `headersHelper` in a project's `.mcp.json` file became dependent on folder trust in Claude Code 2.1.238 (August 20, 2026). From that version, it required the trust dialog for that folder to have been accepted. The same requirement covered inline MCP servers defined in project agent files or in agent files from `--add-dir`. Non-interactive runs received no exemption: the rule also held under `claude -p`.